The search-and-fetch workflow in the Claude Messages API gives each tool its own role. Web search turns up candidate articles, while web fetch retrieves the full content of pages. Between those steps the model selects the most promising results, and at the end it writes a detailed analysis with citations. The workflow appears, for example, when `claude-opus-5-6` is asked to find recent quantum computing articles and analyze the most relevant one, with both tools in the request and `citations` enabled on `web_fetch`.